The Rebalance Rationale Memo is a Markdown template in Claude for Financial Advisors, an Anthropic plugin that gives financial advisors ready-to-run workflows for Claude Cowork. It belongs to the plugin's `portfolio-rebalance-review` skill and sits at `skills/portfolio-rebalance-review/templates/rebalance-rationale-memo.md` in the `anthropics/claude-for-financial-advisors` repository. Its header line carries a "Prepared by" field whose placeholder reads `[Claude draft — for advisor review]`, which labels the memo as a draft for the advisor to check.